**Zoom permission names look like `something:read` or `something:master:admin`. Is there a system behind them, or do I have to memorize each one?**

There is a pattern, and the Zoom plugin (a partner-built Claude plugin in anthropics/knowledge-work-plugins) lays it out in its OAuth scopes reference. The word `resource` stands in for the thing being accessed, such as a meeting or a recording.

- `resource:read` gives read-only access.
- `resource:write` gives read and write access.
- `resource:master` gives full access including delete.

Each of those three is limited to the current user. Adding `:admin` keeps the level of access the same and widens it to all account users, which produces `resource:read:admin`, `resource:write:admin` and `resource:master:admin`.